**Looking up Linear teams and users from Claude**

When the information needed from Linear is about users, two tools apply: `list_users` and `get_user`. A matching pair exists for teams, named `list_teams` and `get_team`. Together these account for four of the 22 tools that the Claude marketplace on claude.com shows for its project management plugin, the Linear connector for Claude.